**Where things live in a self-hosted Managed Agents install on Kubernetes**

Knowing where each item is kept tells you what an uninstall of self-hosted Claude Managed Agents destroys. The uninstall deletes the `cma` and `cma-server` namespaces along with their contents.

| Item | Location | After an uninstall |
|---|---|---|
| Session files | `/workspace` volumes | Deleted for every session, however old |
| Secrets | The two namespaces | Deleted |
| A database inside either namespace | The cluster | Deleted |
| A database outside those namespaces | Elsewhere | Untouched |
| Disks behind the volumes, with reclaim policy `Retain` | Your storage | Kept until you delete them |

Session files survive only if you copy them out first.

The outside database needs care even though it isn't deleted. Using it again takes its password, the encryption key, and any earlier keys held in `CMA_STORE__CREDENTIALS_ENCRYPTION_KEYS_RETIRING`. All of these sit in two Secrets, `cma-server-db` and `cma-server-keys`, which go away with the uninstall. Copy the values before you begin. When the server values file contains `earlierNames: true`, the two Secrets carry the earlier object names, so look those names up first.

Descriptions of chart settings live in the release archive, as comments in each chart's values file:

- The server chart: `kubernetes/server/chart/values.yaml`
- The sandbox chart: `kubernetes/chart/values.yaml`

The paths are easy to confuse. The one without `server/` belongs to the chart that runs the dispatcher and sandbox pods in `cma`.